**IP Allowlist API: availability**

The IP Allowlist API is a beta part of the Claude API that includes `GET /v1/organizations/ip_allowlist`, the endpoint for reading an organization's allowed IP ranges and their enforcement state. Two kinds of organization have access to it: Claude Enterprise organizations and Claude Console organizations. It is not offered to organizations managed through a cloud provider. Requests need the header `anthropic-beta: admin-ip-allowlist-2026-10-22`, and an organization that is not enabled for the beta receives `404`.